Overwrite, don't accumulate: in the Sign in with Claude beta, an app that already holds a refresh token for a user and receives another during a sign-in swaps the old value for the new. The write happens in Step 5, when the account is created or linked, and the token is saved with the user's `sub`. The value itself arrived two steps earlier, in the response to the code exchange, provided that the request asked for the `offline_access` scope. That Step 3 response names it `refresh_token`.